**Worked example: a code migration agent that runs for several days**

A team builds an agent on the Claude API to migrate a large codebase. The work spans many sessions, and the harness process restarts between them. Four problems come up, each matched to a feature.

**Monday morning: too many instructions.** The team has separate guides for database changes, test rewrites and release notes, and any one task needs only one guide. Each becomes a skill: a folder holding a `SKILL.md`. Claude sees the descriptions by default and opens a full file when the task at hand requires it.

**Monday afternoon: stale output.** After many turns, the transcript holds file reads and finished thinking that no longer inform the next step. The team enables context editing, which clears tool results and thinking blocks based on configurable thresholds and writes no summary.

**Tuesday: the window fills anyway.** Long sessions still approach the context window limit. The team adds compaction, so the server condenses earlier context into a compaction block.

**Wednesday: a restart loses progress.** A new session does not know which modules are finished. Neither editing nor compaction helps here, since both operate within one session. The team adds memory, and Claude records progress in files in a memory directory. The memory tool is client-side: Claude works with a `/memories` directory, and the team implements the storage backend. Those files survive process restarts, so the next session can read them.

The finished agent prunes with context editing, summarizes with compaction and persists with memory, a combination that many long-running agents use.